Claude Sonnet, a larger model than Claude Haiku 5.5, is an option for harder ticket classification problems. A developer may pick it in three situations: the tickets call for deep subject matter expertise, the number of intent categories (the labels a ticket can receive) is large, or the classification involves complex reasoning. For simple, high-volume classification, Claude Haiku 5.5 is the suitable choice.